The server command is the part of `uv run client.py <server_command> [args...]` that the Python tutorial client for the Model Context Protocol (MCP) uses to launch a server. If it fails, run it on its own first to check that the server starts, and switch to absolute paths if relative ones aren't working. On Windows, write paths with forward slashes or escaped backslashes; either format works:

```bash
uv run client.py uv --directory C:/projects/weather run weather.py
uv run client.py uv --directory C:\\projects\\weather run weather.py
```